**Design note: a Claude Code adoption report for a Claude for Enterprise organization**

*Goal.* The monthly report pairs per-user usage and cost with the amount of merged code written with Claude Code.

*Usage and cost.* These come from the Claude Enterprise Analytics API, which returns engagement, usage and cost reports per user across Claude surfaces, including Claude Code. The design depends on the Enterprise plan, since the Teams plan doesn't have this API. Our Primary Owner has two tasks in **Organization settings > API** (claude.ai/admin-settings/api-access): switch on the **Analytics API** toggle, and create a key scoped to `read:analytics`.

*Merged code.* This comes from contribution metrics in the Claude Code analytics dashboard, exported as CSV. The feature is in public beta for Teams and Enterprise plans, covers repositories on github.com only, and isn't available with Zero Data Retention or customer-managed encryption keys. Its PR attribution looks at pull requests merged into any branch and credits added lines that match Claude Code sessions on the same files.

*Caveats to print in the report.*

- Long-running PRs can be undercounted. A session counts toward a PR only if it falls between 21 days before the merge date and 2 days after it, so work done five weeks before the merge is outside the window.
- Files that look auto-generated by name or path aren't analyzed. This covers lock files (yarn.lock, Cargo.lock, package-lock.json and similar), generated code (minified files, Protobuf outputs, build artifacts), build directories (node_modules/, target/, dist/, build/) and test fixtures (mock data, snapshots, cassettes).